**Q: I assumed Claude's Microsoft connection only covered Outlook mail. Do I need something separate for Teams and my files, and where do I even turn it on?**

It covers more than mail. The Microsoft 365 connector gives Claude access to five sources: your Outlook calendar, your email, SharePoint documents, OneDrive files, and Teams conversations. So Teams and your files come through the same connector as your inbox. You'll find it in Claude under Settings > Connectors. With it in place, a task like weekly planning can draw on your schedule, your messages and your documents together.